Three failed runs in a row, spread over at least one hour, is the point at which a repeating Claude Tag job turns itself off because its GitHub repository is unreachable. Before that threshold is met, each failure costs only the run in question, and the job retries when its schedule next comes around. This skip, retry and self-disable behavior belongs to recurring scheduled jobs, also called recurring routines.